`None` in Python, `nil` in Ruby, `Optional.empty()` in Java and `""` in Go can all express one thing about a new multiagent thread in Claude Managed Agents (beta): no workflow run owns it. A run ID in the same place means that the thread belongs to that workflow run. The field is `workflow_run_id` on `session.thread_created`, spelled `workflowRunId` in Java, `workflowRunID` in PHP and `WorkflowRunID` in C# and Go, and its raw empty value is `null`.